Nine content rules had accumulated in one prompt after a single week of testing, and every one of them came from something a seller or manager had flagged. The testers were a sales team of 10 at Anthropic, a size that made possible errors feel less daunting and a group committed to giving feedback. Field marketer Adam Ward summed up this pilot of his Claude Code weekly digest with the heading "User feedback is the real prompt engineering."